**We want to manage room templates from a script. What does the Zoom Conference Room Connector API offer for that?**

The Room Template tag of the Zoom Conference Room Connector API has five operations on two paths, as listed in the Zoom plugin's reference in Anthropic's knowledge-work-plugins repository:

```
GET    /crc/room_templates                 ListRoomTemplates
POST   /crc/room_templates                 CreateaRoomTemplate
GET    /crc/room_templates/{templateId}    GetaRoomTemplate
PATCH  /crc/room_templates/{templateId}    UpdateaRoomTemplate
DELETE /crc/room_templates/{templateId}    Deletearoomtemplate
```

On `/crc/room_templates`, GET lists the templates and POST creates a new one. On the path with a `templateId`, GET retrieves that template, PATCH updates it and DELETE removes it. The last column gives the operation IDs. Scopes are defined per operation, so check the Zoom API Hub page for each call before implementing it.